The Monday after a fundraising gala, a nonprofit's development director, Tobias, owes his board a recap. They want to know whether the event paid off, how many people who started signing up finished, which talks drew crowds and how much was donated.

If the gala ran on Blackthorn Events in Salesforce, the reporting tools of Blackthorn Forge MCP cover each of these questions. The product is Blackthorn's MCP server, which lets Claude work live against a Salesforce org. Its reporting group includes dashboards, event metrics, ROI, pipeline/finance snapshots, registration funnels, attendee status, session popularity, email performance, donation reports and CSV export.

Tobias can ask Claude for ROI, the registration funnel, session popularity and a donation report in ordinary language. For board members who prefer a spreadsheet, CSV export is part of the same reporting group.